Picking a Haiku model for web automation with `browser_toolset_20260801`, the Messages API entry for the browser use tool, involves no choice between versions, since just one is listed. The same one appears whether the application calls Microsoft Foundry (hosted on Azure), Claude Platform on AWS, or Amazon Bedrock (bedrock-runtime). That model is Claude Haiku 5.5.